Acting more like a chatbot, or carrying out instructions more effectively, is behavior that a pretrained language model can be trained toward using human judgments. People are given at least two example texts and rank them. Training then encourages outputs resembling the texts placed higher, which brings the model's behavior in line with human preferences. Claude went through training of this type, known as RLHF, for reinforcement learning from human feedback.